**The agent panel in in-process mode**

The agent panel, shown below the prompt input in the lead's terminal, is where you reach teammates when a Claude Code agent team uses in-process mode, the display mode that runs all teammates inside your main terminal. The up and down arrow keys select a teammate, Enter opens its view, and what you type there is sent to that teammate directly. Agent teams, in which a lead session coordinates other Claude Code sessions, are experimental.